**Connectors on third-party platforms in Claude for M365**

Connectors, the links that give Claude context from external tools, take a specific form when Claude for M365 is connected through a third-party platform. On platforms such as Amazon Bedrock, Google Cloud Vertex AI, Microsoft Foundry, or an LLM gateway, the connectors are the MCP servers that your admin configures. This differs from signing in directly with a Claude account, where connectors for Claude for Excel, PowerPoint, Word, and Outlook are enabled in your Claude settings.